An operations analyst wants TRES Finance to stop pulling data from a chain his company no longer uses. He has the TRES Finance plugin in Claude Code and wonders what kind of request reaches the right skill.

The tres-settings-management skill is meant for this. Its description covers requests about org settings, platform settings, configuration, feature flags, enabling or disabling platforms, balance diff, commit strategy, cost basis, ERP, pricing, sync boundaries, or any setting read/write operation.

The description also lists trigger phrases, the wording that signals the skill should be used. They include "get settings", "update settings", "enable platform", "disable platform", "cost basis strategy" and "set min sync date", along with more general ones such as "configure", "turn on" and "turn off". The analyst's request matches "disable platform". A colleague who wants to set how far back a chain is synced would match "set min sync date".